**I need a checklist for our IT team: what falls inside and outside the Claude Enterprise IP allowlist, app by app?**

The Claude Enterprise IP allowlist is in beta. Users connecting from outside the listed ranges lose access to your organization in these apps:

- Claude in a browser, the desktop apps, and the mobile apps
- Claude Code, when users sign in with their Claude account
- Claude in Chrome
- The Office add-ins
- Cowork
- Remote Tools

Connectors and artifacts within those apps are included, with one exception: artifacts that a user shared outside the organization.

Three products aren't covered: Claude Design, Claude in Slack, and Claude Academy.